# How to Join a Zoom Meeting as an Attendee in a macOS Meeting SDK App

Anthropic's knowledge-work-plugins repository on GitHub contains a Zoom plugin under `partner-built/zoom-plugin`. It is a Claude plugin for planning, building and debugging Zoom integrations. Its Meeting SDK skill includes an example called the macOS Join/Start Pattern, which covers two flows for a macOS app built on the Zoom Meeting SDK (joining as an attendee and starting as a host) together with a short list of guardrails. This how-to follows the attendee flow.

The pattern lists four steps, in this order:

1. **Obtain a signature.** The app gets a short-lived signature from its backend.
2. **Initialize and authenticate the SDK.** The app then verifies the result that the callback reports.
3. **Join the meeting.** The join uses the meeting number and the passcode.
4. **Register the required meeting delegates.** Delegates are the app's handlers for the SDK's meeting callbacks, and the pattern has them registered before user interaction.

One guardrail from the same example bears directly on the fourth step. The plugin says to validate delegate callbacks under both the default UI and a custom UI. A check that was run under only one of the two interfaces covers half of what the guardrail asks for, so the callbacks of the delegates registered in step four are to be validated under each.

The example is stored in the repository at `partner-built/zoom-plugin/skills/meeting-sdk/macos/examples/join-start-pattern.md`.